Trail conditions in a mountain park change with snowmelt and rockfall, and the ranger district posts updates on its status page. A hiking-planner app built on the Claude API pastes a copy of that page into its prompt once a week, so by Friday the advice can describe a closure that has already ended.

What the app lacks is current material in front of Claude when the hiker asks. The web fetch tool on Claude Platform exists for that purpose: it augments Claude's context with live web content by fetching and reading specific URLs. Given the ranger page's address, Claude reads what is posted now and answers from it. Because web fetch is a server tool, the API performs the retrieval itself, and the result block follows the `server_tool_use` block in the same assistant turn, matched to it by `tool_use_id`.